On his first week, a junior developer named Elijah inherits a laptop with shell variables, AWS profiles and config files that he did not write. Claude Code is connected to Amazon Bedrock, and a teammate asks which AWS region he is using. He starts opening files one at a time to guess.

The `/status` command in Claude Code answers directly. Typing it in a session displays the resolved AWS region, meaning the one Claude Code settled on after checking `AWS_REGION`, `AWS_DEFAULT_REGION`, the active profile's `region` and finally the `us-east-1` fallback. If the region came from the AWS config files or from that default fallback, the `/status` output also states where it came from. Elijah runs it, sees `us-east-1` attributed to the fallback, and learns that no earlier entry supplied a usable value. He can set `AWS_REGION` to choose another region.